**What Claude can help with, according to the Zoom plugin's contribution guide**

The contribution guide of the partner-built Zoom plugin in anthropics/knowledge-work-plugins lists five tasks where it says Claude can help contributors.

| Task | How Claude helps |
|---|---|
| Research | Search docs, forums, GitHub for information |
| Drafting | Create initial skill content following templates |
| Code examples | Generate working code snippets |
| Cross-referencing | Check consistency across skills |
| Formatting | Ensure markdown is correct |

The same guide tells contributors always to cross-check AI-generated content with official sources.